After a defect review, a continuous improvement lead has a whiteboard of six good ideas and wants all of them in the customer's 8D report as fixes.

The root-cause-capa skill in the Claude for Manufacturing plugin applies a filter. Each action in D5 (Chosen corrective actions) must address D4 (Root cause) specifically and name which link in the causal chain it breaks. The causal chain is the cause written as steps, such as material hardness above nominal, then accelerated tool wear, then true position drifting out.

An action that attaches to no link is an improvement and not a corrective action. The skill's reference says such an action is worth doing but belongs somewhere else, and warns that mixing the two is how a CAPA (corrective and preventive action) closes without fixing anything. Only his ideas that break a link go in D5.